**Q: A supplier emailed new bank details. I assume inbox-manager in the Small Business plugin just drafts a confirmation for me to approve, like other supplier mail?**

No. Changed payment details get their own rule in the inbox-manager skill of Anthropic's Small Business plugin. An email with new bank or remit-to information, an urgent wire request or a lookalike sender domain goes into "Needs you," the bucket for items the owner must deal with personally. The triage rules say a reply is never drafted for such an email and that it should be verified by phone. Ordinary supplier confirmations do go to the "Drafted" bucket with a reply ready for approval, but a change in payment details is excluded from that path.